**Keeping Claude on approved sites**

A documentation helper might need Claude to consult only a vendor's official sites, or to stay away from certain domains. Claude reaches the web through two server tools: web search for current information, and web fetch for the complete content of pages and PDFs at specified URLs. Listing allowed or blocked domains limits where both tools can go. On Claude Platform these lists are named web domain restrictions.